**Decision guide: where nda-review output may go**

The nda-review skill in Anthropic's commercial-legal plugin (claude-for-legal repository) triages inbound NDAs, and it tells Claude to consider the destination of its output before producing any. The key term is the privilege circle, the set of recipients who can get the output without waiving its protection.

**Has the user named a destination?** A channel, a distribution list, a counterparty or "everyone" all count. If one is named, Claude asks whether it is inside the privilege circle.

**Which destinations waive the protection?** The skill lists public channels, company-wide lists, the counterparty or opposing counsel, vendors, and clients (for work product).

**What if the destination looks outside the circle?** Claude flags it and offers three choices:

- (a) the privileged version, for legal only
- (b) a sanitized version for the broader channel
- (c) both

Claude is told not to apply a privileged header silently and then help paste the text somewhere that header will not protect it. The canonical wording of this rule is in the plugin's CLAUDE.md under `## Shared guardrails → Destination check`.

**Are matter workspaces enabled?** These keep context and files separated by matter. When they are on, outputs are written to the folder of the active matter:

```
~/.claude/plugins/config/claude-for-legal/commercial-legal/matters/<matter-slug>/
```

Claude also loads that matter's `matter.md` for matter-specific context and overrides, and it must never read the files of a different matter unless `Cross-matter context` is `on`.